Three internal servers feed Claude at a regional bakery chain: recipes on a `10.x` address, delivery rounds on `192.168.x`, and a new oven-telemetry server at `100.64.12.9`. The developer asks whether a single line for the new address is enough.

It isn't. In the Claude Enterprise MCP tunnel stack, `mcp-proxy` connects by default only to IPv4 addresses in `10.0.0.0/8`, `172.16.0.0/12` and `192.168.0.0/16`. The first two servers work because of that default. Writing a custom `upstream.allowed_ips` list swaps out the whole default list, so any private range still in use must be written again.

```yaml
upstream:
  allowed_ips:
    - 10.0.0.0/8
    - 192.168.0.0/16
    - 100.64.12.0/22
```

No server here uses `172.16.0.0/12`, so it can be dropped. A new range is added only for a legitimate address, and it should be the narrowest one that covers it.